Coding, agentic work and complex reasoning were the use cases Anthropic named for its first generally available models in Microsoft's Foundry platform. Those models, Claude Opus 4.8 and Claude Haiku 4.5, came through the Messages API, and prompt caching and extended thinking were among their core capabilities there. The pair formed the starting lineup of Claude in Microsoft Foundry, whose offering Anthropic said it would keep growing over time.